During Claude Managed Agents onboarding, a user whose agent needs the Linear MCP server is told while the agent is being designed that a Linear API token will be required at kickoff. The token is not requested then. It is collected a single time when the session (the agent's run) is set up, and a smoke test puts it to use there. Flagging early and collecting late expresses a philosophy that the Console quickstart also holds, called "value before credentials".